To use a Claude Code plugin in other projects when you have so far installed it only at project or local scope, install it at user scope too. Claude Code allows this second install. It doesn't refuse with `Plugin '<name>@<marketplace>' is already installed globally`, because that refusal covers plugins already at user scope or installed by managed settings.